**Q: My parser for Claude API RBAC roles expects the created and updated times as Unix epoch integers. Will that work?**

Not against the sample response. For the Get RBAC Role endpoint (`GET /v1/organizations/rbac_roles/{rbac_role_id}`), the sample shows `created_at` and `updated_at` as timestamp strings, not numbers:

```json
{
  "created_at": "2024-10-30T23:58:27.427722Z",
  "updated_at": "2024-10-30T23:58:27.427722Z"
}
```

Each string has a date, a `T`, a time with six fractional digits on the seconds, and a trailing `Z`. Change your parser to read strings in the form `2024-10-30T23:58:27.427722Z`. The two fields come back as part of the `RBACRole` object, and the endpoint is open to Claude Enterprise organizations only.